To log and store what participants type in a meeting's chat, a Zoom RTMS integration registers a listener that receives the message text, the sender's name and a timestamp. The partner-built Zoom plugin in Anthropic's knowledge-work-plugins repository gives an example in its RTMS media types reference. Each message is printed in the form `[Chat] ${userName}: ${text}` and then stored through `saveChatMessage(userName, text)`. The listener is attached to the `chat` event of `RTMSManager`:

```javascript
RTMSManager.on('chat', ({ text, userName, timestamp }) => {
  console.log(`[Chat] ${userName}: ${text}`);
  saveChatMessage(userName, text);
});
```